A script that sends a document to the Claude API exactly once and never refers to it again has nothing to gain from caching it. The reason is that the initial request carries its full cost, and only later requests that reuse the same context receive a lower price. This is how prompt caching behaves, the feature that a TypeScript SDK request turns on with `cache_control: { type: "ephemeral" }` in `client.messages.create`. It is worth using when the context will be sent again in follow-up requests.